A research lab keeps several long-running sessions open with its data-cleaning agent. On Monday the lab lead asked that every tool action be approved by a person, and the developer updated the agent. By Tuesday the open sessions were still acting unprompted.

This is expected in Claude Managed Agents on Amazon Bedrock (beta): an agent update doesn't reach existing sessions. Setting the permission policy `{"type": "always_ask"}`, which makes each call wait for approval, changes the agent but leaves sessions already started as they were.

To apply the new policy, the developer archives each existing session of the data-cleaning agent and starts a new one in its place. The same goes for sessions of any coordinator (an agent that lists other agents) that includes this agent. Such a coordinator is first updated to name the agent's new version, so that its new sessions receive the change.